Google Cloud offers Claude models in a Google managed version and an Anthropic managed version, and a developer might expect each to need its own identifier. For Claude Mythos 5.1, which is limited to organizations verified by Anthropic, one string serves both. The Claude API and Microsoft Foundry accept that string too: `claude-mythos-5-1`, with no prefix. Prefixed forms appear only on the Amazon Bedrock platforms.